During code review, Oskar sees a colleague's script that fetches an agent credential store through AWS. The request is signed with AWS keys and has the version and beta headers, but the session token and workspace ID variables defined at the top are never used.

Anthropic's Claude Platform on AWS example for the beta Retrieve a Vault endpoint sends both as headers. A vault is the Claude Managed Agents store of credentials used during sessions. The session token goes in `x-amz-security-token`, and the workspace ID goes in `anthropic-workspace-id`:

```bash
curl https://aws-external-anthropic.$AWS_REGION.api.aws/v1/vaults/$VAULT_ID \
    -H 'anthropic-version: 2026-10-21' \
    -H 'anthropic-beta: managed-agents-2026-04-01' \
    --aws-sigv4 "aws:amz:$AWS_REGION:aws-external-anthropic" \
    --user "$AWS_ACCESS_KEY_ID:$AWS_SECRET_ACCESS_KEY" \
    -H "x-amz-security-token: $AWS_SESSION_TOKEN" \
    -H "anthropic-workspace-id: $ANTHROPIC_AWS_WORKSPACE_ID"
```

Oskar asks for those two header lines to be added so that the script matches the example's four headers.